**`user_profile.program_status_updated`**

`user_profile.program_status_updated` is a Claude Platform webhook event saying that a customer's Enterprise Frontier Safeguards (EFS) status might have changed. A platform that offers EFS subscribes a webhook endpoint to receive it. Anthropic sends the event in cases such as these:

* Anthropic approves the customer or withdraws approval.
* A feature covered by the approval becomes `inactive`.
* The platform ends EFS for the customer.